**A marked EFS card and your next step**

You have switched to a workspace on the Claude Console's Data retention page to enable Enterprise Frontier Safeguards, a beta on Claude Platform, and the card carries a badge. There is no need to guess at the cause, because the reason and the action to take are both on the screen. They appear in the tooltip of the **Ineligible** badge on the **Enterprise Frontier Safeguards** card.